**Do I have to generate a separate hillclimb report for the `test` split to get honest numbers? I figured the totals were baked in for the full set.**

One report is enough, because the totals are not baked in. The hillclimb `report.html` calculates its aggregates from `examples[].results` at render time. When you filter by split (an example's `split` is `"train"`, `"val"` or `"test"`) or by tag, the `% (n/N)` figure always matches the rows currently listed. Narrow the view to `test` and both the percentage and the counts describe those rows. The fallback values in `variants[].metrics` are a different matter: they are supplied per variant, and they are used only for metrics that no example scores.